The Claude Science beta, announced by Anthropic on June 30, 2026, runs on macOS and Linux. It is offered on four plans: Pro, Max, Team, and Enterprise. A condition applies to two of them: on Team and Enterprise, an admin has to enable the app, which is a workbench for scientists.